For the prompt "What is quantum computing?", an illustrative set of first-word odds is 30% "Quantum", 23% "Great", 19% "Are", 10% "What", 10% "This", and 8% "To". Claude on Google Cloud's Vertex AI will not necessarily choose "Quantum", because its selection mixes probability and randomness to keep replies natural and varied. The odds come from an output layer that receives the contextualized embeddings, and this stage of processing is called generation.